A scrum master studying how an autonomous coding agent is briefed wants to know which controls sit above the list of waiting work in the sample app. The answer is in the Canopy build plan, `prompts/canopy/BUILD_PLAN.md`, in Anthropic's archived GitHub repository anthropics/riv2025-long-horizon-coding-agent-demo. The plan specifies Canopy, a JIRA-like project management application, and gives it a backlog view titled "Backlog".

The header of that view has a sprint planning button that opens sprint planning mode, a filter input for quick filtering by text, and a create-issue button that works inline or through a modal. A group-by dropdown offers four choices: None, Epic, Assignee and Priority. Bulk actions appear in the header when items are selected. The repository was built for the AWS re:Invent 2025 demo and is no longer maintained, so the plan serves as reference material.